`disableEssentialTelemetry` governs the essential telemetry of Claude Desktop on third-party (3P). While it is `false`, the perimeter firewall must allow `claude.ai`, which receives crash and error reporting as well as performance timing. Seven more hosts are needed for performance timing: `browser-intake-datadoghq.com`, `browser-intake-us3-datadoghq.com`, `browser-intake-us5-datadoghq.com`, `browser-intake-ap1-datadoghq.com`, `browser-intake-ap2-datadoghq.com`, `browser-intake-datadoghq.eu`, and `browser-intake-ddog-gov.com`. Versions earlier than 18.19841.0 send crash and error reports to Sentry hosts instead.